**Q: So the long requirement-by-requirement write-up from `policy-diff` only shows up when there's an actual gap in a final or proposed rule. Have I got that right?**

A: You have. The `policy-diff` skill, from the regulatory-legal plugin in Anthropic's claude-for-legal repository, branches on the type of input and on the result. Its full per-requirement analysis is reserved for a final rule or an NPRM (notice of proposed rulemaking) that has at least one gap against the target policy. In the skill's words, "The detailed diff format is for diffs that actually find gaps." The other cases get shorter treatment: a final rule or NPRM with no gaps against the named policy is compressed into one paragraph, and a pre-rule ANPR or RFI, which imposes no requirements, gets a pre-positioning analysis.